**A coding agent runs out of output before finishing its answer**

Picture a lengthy coding job on Claude Sonnet 5 at `xhigh` effort: the model thinks at length, begins its reply, and stops partway. Adaptive thinking used most of a limited budget, and the Claude API signals the cutoff with `stop_reason: "max_tokens"`. Giving the request a larger `max_tokens` fixes the problem, and so does stepping down to `medium` effort. Prevention matters at the upper three levels, `high`, `xhigh` and `max`, where the limit must accommodate tool calls as well as thinking.